An invoice-reading service already runs on the first-party Claude API, using PDF input, citations and prompt caching. Its owners want to move it to Claude Models on Google Cloud (Anthropic managed), the platform that Anthropic operates, and a developer has begun a spreadsheet to test every feature one by one.

Most of that spreadsheet is unnecessary. Feature availability on Claude Models on Google Cloud (Anthropic managed) follows the first-party Claude API, apart from a specific set of features with their own status. These include fast mode, MCP tunnels, self-hosted sandboxes, user profiles, computer use, server-side `fallbacks`, `inference_geo` and Managed Agents webhooks.

The method is to check whether a feature is among those exceptions, and otherwise to take its first-party status. PDF input, citations and prompt caching are not exceptions and are generally available on the first-party API, so the invoice service can use them here.